**I assumed `exclude_deleted_users` would leave me with active users only, but rows with a null actor are still there. Why?**

The parameter is narrower than that. In the Usage and Cost Analytics API (beta), `exclude_deleted_users` drops a row only when its `actor` is a user with `deleted: true`. Rows for other identities stay, and so do rows with `actor: null`, which hold unattributed usage. To limit the report to users, add `actor_types[]=user_actor` as well. The parameter also has a prerequisite for anyone bringing it over from the legacy Claude Enterprise per-user reports: the request must include `group_by[]=actor`, or it returns a 400 error.